Farah's first draft for a wedding-photo gallery service launched the deploy right after asking the agent for one, then immediately reported success. She had no call ID to answer and no real outcome to report.

The Python tutorial client for async tools in Claude Managed Agents (beta, header `managed-agents-2026-04-01`) ties both steps to real moments. The start signal is the `agent.custom_tool_use` event, which carries the call's `id` and `input`; on its arrival, the client runs `deploy` in a background thread. The `user.custom_tool_result` event goes out only after the work has succeeded or failed:

```python
def deploy(call_id: str, tool_input: dict[str, object]) -> None:
    try:
        text, is_error = run_deploy(tool_input), False  # Your own code
    except Exception as error:
        text, is_error = f"Deploy failed: {error}", True
    client.beta.sessions.events.send(
        session_id,
        events=[
            {
                "type": "user.custom_tool_result",
                "custom_tool_use_id": call_id,
                "content": [{"type": "text", "text": text}],
                "is_error": is_error,
            },
        ],
    )
```

Failures get a result too, because a call stays open until it has one. This client suits only `always_allow` tools.